**We use Ceviche already. My understanding is that the Claude connection has to be enabled for our team first, and that we need to go through Ceviche for that. Correct?**

Correct on both counts. Ceviche MCP, the read-only connection that lets Claude answer questions about your books in Ceviche, is turned on per team. To have it turned on, your team contacts Ceviche at operations@ceviche.ai. Enabling it for the team is separate from signing in: users of Ceviche MCP also sign in with their Ceviche account, and according to Ceviche's listing in the Claude marketplace, Claude then sees exactly what that user can see in Ceviche and nothing more.